A museum educator, Callum, spends evenings hunting for small pictograms to brighten his slides on marine life. He would like Claude to find them while it works on the deck, and he asks what gets sent where.

Icon search in Claude for PowerPoint lets Claude search Microsoft's icon library. It is available only when users sign in with a Claude account and inference goes to `api.anthropic.com`, so it is absent on third-party platforms such as Amazon Bedrock or Microsoft Foundry. During a search, the add-in sends the search words that Claude writes to `pivot.claude.ai`, which passes them to Microsoft's icon service. Those words can reflect the conversation or the presentation, so Callum's topic may show up in them. The request to Microsoft does not include the user's account or email address.